**I'm new to the Zoom Meeting SDK on Linux and trying to run the demo app from the Zoom plugin for Claude. What goes in its settings file?**

The Meeting SDK Linux reference in the partner-built Zoom plugin (GitHub repository anthropics/knowledge-work-plugins) uses a file called `config.txt`, made of `key: "value"` lines. It has nine keys: `meeting_number`, `token` (a JWT), `meeting_password`, `recording_token`, `onBehalfOf_Token`, and four raw-data switches named `GetVideoRawData`, `GetAudioRawData`, `SendVideoRawData` and `SendAudioRawData`. Those switches are booleans, but they are written as quoted strings, "true" or "false". The values below are sample data to replace with your own.

```
meeting_number: "1234567890"
token: "eyJhbGciOiJIUzI1NiIsInR5cCI6IkpXVCJ9..."
meeting_password: "abc123"
recording_token: ""
onBehalfOf_Token: ""
GetVideoRawData: "true"
GetAudioRawData: "true"
SendVideoRawData: "false"
SendAudioRawData: "false"
```